Claude Ship, Anthropic's product for reviewing, fixing, and approving pull requests, gives admins settings for each repository. They choose the review level, which is Quick, Standard, or Deep, and they choose when reviews run. Admins also configure spend limits. Claude Ship works with the branch protection and required checks that a team already has in place.